**Hi all, first agent project in Go. Claude calls my tools over and over, and I'd like the API to clear out the older results for me. How is that request set up?**

You want the clear-tool-uses edit, part of the Claude API's context editing beta. In the Anthropic Go SDK, add the beta `anthropic.AnthropicBetaContextManagement2025_06_27` and place the edit in `ContextManagement.Edits` on `anthropic.BetaMessageNewParams`:

```go
Betas: []anthropic.AnthropicBeta{anthropic.AnthropicBetaContextManagement2025_06_27},
ContextManagement: anthropic.BetaContextManagementConfigParam{
    Edits: []anthropic.BetaContextManagementConfigEditUnionParam{
        {OfClearToolUses20250919: &anthropic.BetaClearToolUses20250919EditParam{
            Trigger:      anthropic.BetaClearToolUses20250919EditTriggerUnionParam{OfInputTokens: &anthropic.BetaInputTokensTriggerParam{Value: 30000}},
            Keep:         anthropic.BetaToolUsesKeepParam{Value: 3},
            ClearAtLeast: anthropic.BetaInputTokensClearAtLeastParam{Value: 5000},
        }},
    },
},
```

Treat 30000, 3 and 5000 as example values. Send the request with `client.Beta.Messages.New`, and note that `compact-2026-01-12` is the wrong beta for this edit.